**Q: How did NBIM's own staff feel about working with Claude? Is anyone quoted?**

Employees at Norwegian Bank Investment Management (NBIM), which manages Norway's sovereign wealth fund, reported that they could focus on more strategic, enjoyable work instead of tedious tasks. Anthropic's financial services guide to building autonomous AI agents quotes NBIM's Head of Service Provider Management on the point: "I can now move on from tedious requirements writing to improving our processes, following up more on vendors, or doing greater budgeting." The guide offers these reports as an impact of the Claude deployment that extends beyond its metrics.